# Decision guide: which Grafana endpoint fits the task?

The choices below follow the Grafana HTTP API reference in the grafana-api skill of the grafana plugin (anthropics/claude-tag-plugins).

**To see what is firing now,** use a read-only, Prometheus-compatible call. `GET /api/prometheus/grafana/api/v1/alerts` gives a flat list of active alert instances. `GET /api/prometheus/grafana/api/v1/rules` gives rules by group, with `state` (`firing`, `pending` or `inactive`), `health`, `lastEvaluation` and `alerts[]`. A datasource UID in place of `grafana` points either call at an external Alertmanager or Prometheus.

**To handle several rules together,** `GET` or `PUT` `/api/v1/provisioning/folder/{folderUid}/rule-groups/{group}`, which covers a whole rule group with its shared interval. When YAML or HCL is wanted, call `GET /api/v1/provisioning/alert-rules/export`, for instance with `format=yaml`.

**To suppress notifications during time windows,** use `GET` or `POST` on `/api/v1/provisioning/mute-timings`. Contact points of a type such as `slack` or `pagerduty` are listed or created at `/api/v1/provisioning/contact-points`, and a message template is created or updated with `PUT /api/v1/provisioning/templates/{name}`.

**To add an annotation,** send `POST /api/annotations` with `time` in milliseconds, an optional `timeEnd`, `tags` and `text`. The body also takes `dashboardUID` and `panelId`; leaving out the dashboard makes the annotation global. `GET /api/annotations` lists annotations with a default `limit` of 100 and has no `page` parameter.

**To share a dashboard,** pick between two calls. For a link with a pinned time range, `POST /api/short-urls` takes only a `path`, without the host, and answers with `uid` and `url`. For a snapshot made from dashboard JSON, `POST /api/snapshots` takes `dashboard`, `expires` (seconds) and `external`, and answers with a share key.